**`ignore_changes = [content]` on `anthropic_beta_memory`**

`lifecycle { ignore_changes = [content] }` keeps Terraform from overwriting a memory document's text. It belongs on the `anthropic_beta_memory` resources of documents that agents own. In Claude Managed Agents, agents edit memory documents during sessions, so an Anthropic Terraform provider configuration that also manages a document's content can overwrite those edits.

```hcl
# inside an anthropic_beta_memory resource
lifecycle {
  ignore_changes = [content]
}
```